Priya manages grants at a small environmental nonprofit, and her funding proposals all live in Word. When she wants help from an AI, she copies a few paragraphs out of the file, pastes them into a chat window in her browser, waits for a reply, and pastes the result back. After a dozen rounds she has lost track of which version of each paragraph is current.

Claude for Word fits her situation because it works with her directly in her document. The proposal itself is the place where she and Claude do the work, so she has no need to move text to a separate window and back. Priya can stay in the Word file that she will eventually submit and collaborate with Claude there, using Claude for Word in place of her copy-and-paste routine.